**I assumed the tool list in an MCP App view is frozen once it connects. Can I turn off my editing tool while no document is open?**

The list isn't frozen. App tools, which a view registers so Claude can act on what's on screen, can be enabled, disabled, updated, removed, or added while the view is open. With `app.registerTool` (`@modelcontextprotocol/ext-apps` 1.7.0 or later), store the handle it returns and call `enable()`, `disable()`, `update()`, or `remove()` on it:

```ts
// handle is the value returned by app.registerTool
handle.disable(); // no document is open
handle.enable();  // a document is open again
```

Adding a tool after `connect()` takes another call to `app.registerTool`. A change to a tool's name, title, description, or input schema can make Claude ask the user for approval again.